**Q: Who can serve as an ISM in a clinical trial, and what is that person mainly responsible for?**

A: An Independent Safety Monitor (ISM) can be a physician, a nurse or another individual with relevant expertise. That definition comes from the Phase 2 and 3 clinical trial protocol template included with the clinical-trial-protocol skill in Anthropic's anthropics/healthcare GitHub repository. According to the template, the ISM's primary responsibility is "to provide independent safety monitoring in a timely fashion." The role is therefore not restricted to physicians, provided the person has relevant expertise.